# Claude Haiku 4.5 versus Claude Haiku 5.5 on Claude Managed Agents: four questions

Anthropic ran 79 scripted agent tasks, an internal set, as Claude Managed Agents sessions in October 2026, five attempts per task per model.

**How large was the quality gap?**
Claude Haiku 5.5 passed 91% to 93% of attempts across three runs on October 8 and 9, 2026. Claude Haiku 4.5 passed 63% in a run on October 8. Claude Sonnet 4.6 graded each attempt against a checklist, and one unmet line failed the attempt, so the rates depend on that grader.

**Were both models configured identically?**
No. Anthropic set Claude Haiku 5.5's effort to `medium` and sent neither model a thinking setting or an output limit, leaving thinking to Managed Agents' own settings for each model. Claude Haiku 5.5 used thinking in 59% of requests and Claude Haiku 4.5 in 22%. The result compares the models as served.

**Did both benefit from prompt caching?**
Unequally. A prompt must reach a minimum length to be cached: 4,096 tokens on Claude Haiku 4.5 and 512 on Claude Haiku 5.5. Claude Haiku 4.5 left 80% of its requests uncached, and each of those had a prompt of about 4,100 tokens or fewer.

**Did the bill drop as far as the price list?**
It dropped less. Token prices fell by up to 90% between the two models, while the token cost of the 79 tasks fell about 75%. Roughly 5% of Claude Haiku 5.5's requests had prompts over 100,000 tokens. Those pay higher long context prices, and they made up 73% of its cost. These costs use list prices with 5-minute prompt caching and exclude session runtime.